# A post-parity burndown from start to finish

This is the order of events for `prompts/06-post-parity.md`, the "06 — Post-parity burndown" prompt in Anthropic's Claude Code Migration Kit, a set of prompts and scripts for porting code between languages with Claude Code.

1. **Before the run.** The Step 6 done-gate must already be cleared. All parity tests pass, the original suite has been re-run clean against the original code, and the Step 6 report documents both counts. Running the burndown in parallel with the done-gate is ruled out.
2. **Collection.** Claude uses a workflow and greps the target tree for every `BUG(port)`, `TODO(port)` and `PERF(port)` marker, the labels that record deferred work. Recalling markers from memory is not allowed.
3. **Receipt.** The report begins with per-marker counts, shown as actual grep output instead of a described total.
4. **Classification and fixes.** Each marker is classed as "fix now" or "document and close", and each fix is checked for parity.
5. **Stop.** Claude halts and shows the user two things: the classification table and the parity results for each fix. No change is merged until the user signs off.
6. **Cost record.** Claude appends a single timestamped line for the step to `migration/cost-log.tsv`.

When the cost log does not exist yet, Claude creates it with this header, where `\t` stands for a tab:

```
step\ttimestamp\twall_clock_min\ttokens\tsubagents\tmodel
```

Fields hold real values where they are available and `unknown` where they are not. The row is plain tab-separated data, without `key=` prefixes.